**When EFS and ZDR eligibility is required in a promptable offering**

Eligibility for Enterprise Frontier Safeguards (EFS) is required of every end customer of a promptable offering at the time you first serve that customer with EFS. An end customer is a customer of your own product, and a promptable offering is one where they give Claude open-ended instructions and get open-ended output. Zero data retention (ZDR), which is offered on certain models, follows the same rule: each end customer has to be eligible for it.